**What the LLM judge accepts in the Claude Cookbook RAG evaluation**

The LLM judge in the July 2024 Claude Cookbook guide "Retrieval augmented generation" compares each generated answer with a reference answer and grades on substance instead of wording. In the recorded run the judge was Claude 3.5 Sonnet. It passed an answer that said "Claude Console" where the reference said "Developer Console", calling that a minor difference in terminology. It also tolerated small omitted details, and it accepted extra information or code examples as long as they did not contradict the reference.